**What was `option.WithConfigQuiet` in the Anthropic Go SDK keeping quiet, and does it still do that?**

It suppressed a warning that v1 logged when a client had competing credentials. For example, passing `option.WithAPIKey(apiKey)` together with `option.WithProfile("work")` sent the API key and logged a warning. That warning is gone in the Go SDK v2, where two credential options on `anthropic.NewClient` make every request fail instead. With nothing left to suppress, `option.WithConfigQuiet` now does what `option.WithConfig` does and is deprecated. Use `option.WithConfig` in its place.